To keep his repository tidy, a game studio's tools developer tucked an unfinished level-design plugin inside the folder of the studio's general plugin. The unfinished one is marked hidden, yet a designer reports reading its files and seeing Claude use one of its skills.

In a Claude Team or Enterprise organization, a plugin meant to stay hidden shouldn't sit inside another plugin's folder. Members who can see the outer plugin can read the inner plugin's files, even when the inner plugin's availability is **Not available** in **Organization settings**. Claude can also load the inner plugin's skills with the outer plugin, such as when a `skills` path in the outer plugin's `plugin.json` covers them.

The developer should give the level-design plugin its own folder outside the general plugin's. The outer plugin's earlier versions keep the files after the move.